# Code Review: A Lookup Script That Drops the Beta Header

A pull request adds a shell script that fetches an organization webhook endpoint from the Claude API:

```bash
curl https://api.anthropic.com/v1/organizations/webhooks/$WEBHOOK_ENDPOINT_ID \
    -H 'anthropic-version: 2026-10-21' \
    -H "Authorization: Bearer $ANTHROPIC_API_KEY"
```

The author's note says that any `404` means the endpoint is gone.

**Comment 1: the route is right.** `GET /v1/organizations/webhooks/{webhook_endpoint_id}` is the Get Organization Webhook Endpoint operation, which returns a single organization webhook endpoint given its ID. It is a beta API.

**Comment 2 (blocking): the required header is missing.** The script keeps `anthropic-version`, which is an optional string for this operation, and omits `anthropic-beta`, which must include `webhooks-2026-10-07`. Every request to this API needs that beta value. As written, the script gets `404` on each run, the same response as for an API that does not exist. The fix is one added line:

```bash
curl https://api.anthropic.com/v1/organizations/webhooks/$WEBHOOK_ENDPOINT_ID \
    -H 'anthropic-version: 2026-10-21' \
    -H 'anthropic-beta: webhooks-2026-10-07' \
    -H "Authorization: Bearer $ANTHROPIC_API_KEY"
```

**Comment 3: the note about `404` is too strong.** This status can result from leaving off the beta header, and it can also result from Anthropic not yet having turned organization webhook endpoints on for the organization. Please reword the note so that whoever runs the script checks those two conditions before concluding anything about the endpoint.